Legacy ZDR, short for Legacy zero data retention, rules out turning on Enterprise Frontier Safeguards (EFS) for an existing Claude Platform workspace. A company offering EFS to customers creates a new workspace instead. Two other cases also fall outside the usual steps for existing workspaces. The Default Workspace is excluded from turning on EFS, and a workspace that's linked to one customer follows the separate rules for linked workspaces.